**Command to register an MCP server with Claude Code?**

*Server's built. How do I hook it up?*

Register it from the command line with `claude mcp add`:

```bash
claude mcp add [server-name] [command-to-start-server]
```

Two pieces go after `add`. The first is the name for the server, and the second is the command that starts it. An MCP (Model Context Protocol) server provides Claude Code with extra tools, resources or integrations, and Claude Code's built-in MCP client is what connects to it. As a concrete case, a server named `documents` that starts with `uv run main.py` is registered with `claude mcp add documents uv run main.py`. After registration, Claude Code connects to the server automatically when it starts up.